An engineer on a restaurant-ordering chatbot has deployed a bucket for Claude safety data. In the Claude Console, **Test setup** fails at the IAM roles, and rereading the roles' trust policies turns up nothing wrong.

One cause lies above the account. For customer-owned storage in Enterprise Frontier Safeguards (EFS), a Claude Platform beta, Anthropic has to assume roles in your AWS account. If your AWS organization has a resource control policy (RCP) that denies AWS STS actions to principals outside the organization, AWS rejects those requests regardless of what the trust policies say.

The fix is an exception in that policy for Anthropic's AWS account, `804820989669`. The engineer can check the change by running **Test setup** again. Organizations with no RCP of this kind don't need the exception and can skip the step.